Before adding a food-ordering plugin to Claude, a software tester wants to see exactly which operations it exposes. He prefers a list of precise identifiers to a general description.

The listing for Order by Cash App in the Claude marketplace on claude.com gives that list under the heading "Tools". It names seven:

```
discover-nearby-restaurants
get-multiple-menus
get-restaurant-ordering-view
get-single-menu-view
get-single-menu
create-cart
app_create-cart
```

A few details matter when he copies these into his notes. Three names mention menus: `get-multiple-menus`, `get-single-menu` and `get-single-menu-view`, and the last two are separate entries that differ only by the `-view` ending. Two names mention a cart: `create-cart` and `app_create-cart`. The second of these is the only identifier with an underscore, in its `app_` prefix, while the other six use hyphens alone. The remaining two tools are `discover-nearby-restaurants` and `get-restaurant-ordering-view`.